Two branches are waiting for review at a company that builds an astronomy-club research bot. One turns the model down to its lightest setting, and the other nudges it with a running timer. Anthropic compared both options on a single Claude Opus 5.5 agent on the Claude API. The first is `low` effort. The second keeps `medium` effort and adds a time-matters sentence to the task plus a clock such as `[elapsed 252s]` before every request.

Lowering effort saved more time and cost, and it lost more score. The sentence and clock at `medium` outscored `low` by 9.2 points on the DRACO deep-research benchmark, 2.5 on Humanity's Last Exam, and 11.0 on an internal physics problem set. In exchange, the typical task took 1.2 to 3.2 times as long as at `low`. The timer branch protects more quality, and the `low` branch is faster.